**`anthropic::types::beta::messages::MessageCreateParams` for compaction requests**

`anthropic::types::beta::messages` holds the types that `client.beta().messages()` accepts in the Claude API Rust SDK. Most carry a `Beta` prefix, like `BetaMessageParam`, but `MessageCreateParams` does not. A request for compaction, a beta context management feature, must therefore import `MessageCreateParams` from this module instead of `types::messages`.

```rust
use anthropic::types::beta::messages::{
    BetaCompact20260112Edit, BetaContextManagementConfig, BetaMessageParam, MessageCreateParams,
};

let params = MessageCreateParams::new("claude-opus-5-6", [BetaMessageParam::user("Hello")], 16000)
    .add_beta("compact-2026-01-12")
    .context_management(BetaContextManagementConfig::new().add_edit(BetaCompact20260112Edit::new()));
let message = client.beta().messages().create(&params).await?;
```